**My manager wants our organization's Academy enrollments pulled into a report. I'm using Anthropic's TypeScript package. Where do I find them?**

Academy enrollments are available through a beta method in the Anthropic TypeScript SDK, under the organization's `academy` resource:

```ts
client.beta.organization.academy.enrollments.list({ ...params })
// -> BetaAcademyEnrollmentsPageCursor
```

The method takes a params object and has no positional ID. It sends GET /v1/organizations/academy/enrollments and returns the organization's enrollments as a `BetaAcademyEnrollmentsPageCursor`. Include the whole chain when you write the call: `list` belongs to `academy.enrollments`, one level below `academy`.